Human handle times dropped by as much as 80%, while automated resolution went up by as much as 10%. Those figures come from Anthropic's case study on Zendesk and apply to the customers who were running custom agents. Custom agents are the business-specific AI agents that companies set up through Zendesk, the provider of AI for customer and employee service, and Claude powers them.